`GET /v1/compliance/transparency_log/tile/entries/{index}` reads an entry bundle from the Access Transparency transparency log, a beta feature of the Compliance API. The body is `application/octet-stream` and holds consecutive leaf entries, each prefixed with its length as a big-endian `uint16`, as C2SP tlog-tiles specifies. Addressing, the partial form, caching, and errors are identical to those of hash tiles, served at `GET /v1/compliance/transparency_log/tile/{level}/{index}`.